The owner of a small fabrication shop has a system with no connector, usable API or database access, and she asks what she would actually receive for the remaining options. The `custom-connector` skill in Anthropic's Claude for Manufacturing plugin has a deliverable for each of the last three rungs of its access ladder. At Tier 5, a Zapier bridge, it writes a Zap specification (trigger, filter, action, field mapping, destination) plus a cost estimate at her volume, and the customer builds it in Zapier's UI. At Tier 6, screen-level automation (RPA), it produces a recommendation against it with the specific reasons, and a person preferably does nothing. At Tier 7, a scheduled export, it writes a complete export specification covering fields, types, format, cadence, naming and landing path, and the customer's IT builds the export from that.